**Making a step-by-step agent run as an overnight job**

Marta's agent reviews warranty returns: it looks up the order, then the customer history, then decides. Nobody reads the verdicts until morning, yet she pays interactive rates.

The Claude Batch API suits this work, but it needs independent, single-shot requests, and her loop waits on each tool result. The Claude Cookbook guide "Cost Optimization on the Claude API" (August 9, 2026) reshapes such a task: pre-fetch every record the loop could ask for, inline them in one user message per task, attach only the terminal tools (those that record a decision), and put an explicit cache breakpoint on the shared system block. In Python, these fields go in each request's `params`:

```python
"system": [{
    "type": "text",
    "text": SYSTEM_PROMPT,  # shared by every task
    "cache_control": {"type": "ephemeral"},
}],
"tools": terminal_tools,  # decision tools only
"messages": [{"role": "user", "content": prefetched_records}],
```

Flattening can change how the model reasons, so Marta should recheck her pass rate.